**Design note: one stored number for a self-summarizing agent**

*Context.* Our migration agent calls `claude-opus-5-6` on the Claude API with a task budget, the beta feature (header `task-budgets-2026-03-13`) that gives the model an advisory token countdown for a whole agentic loop. The budget's `total` is 128,000. When the conversation grows long, our own code replaces older messages with a short summary. We call this client-side compaction.

*Problem.* The server has no memory of the budget spent before such a rewrite. Unless we intervene, the countdown resets to `total`. The optional `remaining` field of `task_budget` tells the server where to resume.

*Decision.* Session state holds one figure: the token usage of all messages removed from the history so far. `remaining` is `total` minus that figure. Three rules govern it.

1. **Only removed messages go in.** Anything still in the outgoing `messages` stays out of the figure, and that includes the summary we inserted. The server counts those tokens itself.
2. **Only compaction changes it.** An ordinary request that appends a tool result leaves the figure untouched.
3. **Every later request carries it.** The compacting request is the first to send `remaining`, and each request after it sends the same value until the next compaction.

*Illustration.*

| Event | Removed so far | `remaining` sent |
| --- | --- | --- |
| Before any compaction | 0 | omitted |
| First compaction | 45,000 | 83,000 |
| Following tool-result requests | 45,000 | 83,000 |
| Second compaction removes 30,000 more | 75,000 | 53,000 |

*Constraint.* The countdown is visible only to the model. The response `usage` object has no `task_budget` information, so we derive the figure from token usage that we record ourselves.